**Why Claude can answer in a channel that was just removed**

Someone mentions Claude in a Slack channel that was removed from Claude Tag, and Claude replies. The channel now has a new ID, no settings of its own, and none of its former memory. This happens when the value the channel inherits, such as its workspace's, is on; had it been off, Claude would have stayed off. Channel removal, offered in the beta Claude Tag API for Claude Enterprise organizations, deletes the channel's own settings and leaves the inherited value unchanged.